To declare that a trial will follow its protocol, International Conference on Harmonisation Good Clinical Practice (ICH GCP) and applicable state, local and federal regulatory requirements, a generated protocol carries a dedicated statement of roughly 50 lines. Claude is directed to pick one of two template wordings for it. This part of the document is titled Statement of Compliance, and the instruction to produce it comes from the foundation step of Anthropic's clinical-trial-protocol skill in the anthropics/healthcare GitHub repository.